**Could someone show a complete MCP tool definition for something like "tell me the server's time," where nothing gets passed in?**

SEP-1613, the Model Context Protocol (MCP) proposal created on 2025-10-06, uses exactly that case as its example of a tool with no parameters:

```json
{
  "name": "get_current_time",
  "description": "Returns the current server time",
  "inputSchema": {
    "type": "object",
    "additionalProperties": false
  }
}
```

The `inputSchema` here accepts only an empty object, `{}`. It has no `$schema` field, so it falls under the default dialect (JSON Schema version) that the proposal established, JSON Schema 2020-12. The field holds a real schema because `inputSchema` must not be `null`. SEP-1613 is a Final historical record, and the current MCP specification is the authority on present requirements.